**Flag value syntax in the `ant` CLI**

Flags in `ant`, the Claude API's command-line tool, map directly to the scalar fields of a request. Flags for structured fields accept either strict JSON or a relaxed YAML-like syntax, in which keys are unquoted and quotes around strings are optional.

```bash
ant beta:sessions create \
  --agent '{type: agent, id: agent_011CYm1BLqPXpQRk5khsSXrs, version: 1}' \
  --environment-id env_01595EKxaaTTGwwY3kyXdtbs \
  --title "CLI docs test session"
```

In this command for the beta sessions resource, `--environment-id` and `--title` are scalars, while `--agent` holds an object in the relaxed form.